**What does "settle events" mean for a session that's out of budget?**

*New to Claude Managed Agents. I saw the phrase and can't tell what it covers, or whether sending one gets my agent moving again.*

Settle events are the only events a session accepts while it sits at its budget cap. There are four:

- `user.tool_confirmation`
- `user.tool_result`
- `user.custom_tool_result`
- `user.interrupt`

Anything that would start new work, `user.message` included, is refused with a 400 that names this list. Being accepted isn't the same as resuming, though: not one of the four restarts a paused session. An interrupt sent while all threads are paused at the cap is simply ignored. To get the agent working again, update the session's budget to exceed the consumed list cost, or remove the budget.